**A prototype that keeps Claude's notes in `./memory`**

For a prototype on one machine, a folder is often all the storage that Claude's memory needs, and hand-coding each file command would be wasted effort. Python and TypeScript developers can skip that work, because their SDKs contain a ready-made local-filesystem implementation of the Claude API memory tool. A Python program imports it from `anthropic.tools` and points it at a directory with `base_path`, as in `BetaLocalFilesystemMemoryTool(base_path="./memory")`. For a database or cloud storage, Python offers `BetaAbstractMemoryTool` to subclass and TypeScript offers `betaMemoryTool`.